**I've got a long flight with no wifi coming up. Since my Claude artifact is installed as a regular desktop app now, can I just launch it up there?**

You won't be able to open it without a connection. An app installed from a Claude artifact through "Install as app" opens only when two conditions are met: you are online, and you are signed in to Claude. That holds even though the app has its own icon and runs in its own window on Mac or Windows. The app uses your Claude account rather than a separate login or an API key. Anthropic announced the feature in beta on November 24, 2026.